A pre-upgrade scan that inspects only the top-level blocks of each `user` message can miss a failing case in the Claude Messages API. Populated `citations` arrays also count when the `text` block carrying them is one layer down. As of API version `2026-10-21` (chosen through the `anthropic-version` header), such a request is answered with a 400 error. The container to look inside is the `search_result` block.